A design system synced from code stores a copy of the product's components as they were at the last sync. A design system is where Claude keeps a team's colors, type and components, and Claude Design builds prototypes from it. Because the copy reflects only the most recent sync, the design system should be synced again after a release so that new designs use the updated library.